Nobody on the team behind a tabletop-campaign organizer is sure whether their code alters old messages between turns. It builds the `messages` array itself, and they'd like evidence before leaving Claude Fable 5.

Claude Fable 5.2 runs a prefix check: a `thinking` block sent back after its preceding `system` prompt, `tools` or messages changed gets a 400 error by default. A test session exposes those edits:

1. Run a session against `claude-fable-5-2` with the `thinking-binding-controls-2026-08-01` beta header.
2. Set `prefix_mismatch_behavior: "drop_block"`, which drops the affected blocks and lets the request continue.
3. Log `input_transformations`.
4. Fix every `prefix_binding_mismatch` entry in the log.

Treat `"drop_block"` as a testing aid or stopgap here, because dropping blocks can raise output tokens.